**Cloud options in the Zoom plugin's chatbot setup example**

The chatbot setup example in the partner-built Zoom plugin, found in Anthropic's knowledge-work-plugins repository, lists five cloud options for deploying a Zoom Team Chat bot to production. They are Heroku, AWS Lambda, Google Cloud Run, Digital Ocean App Platform and Vercel. Vercel is the only entry that carries a qualifier: the example lists it as "Vercel (with serverless functions)".